A backend engineer at a payments startup sees the company's code-review plugin active in claude.ai, and then finds that it stays on in her Claude Code session as well. She hadn't expected a choice made for the Claude apps to follow her there.

An Owner of her Claude Team or Enterprise organization set that plugin's availability to **Required** under **Default access** in **Organization settings**. A required plugin is installed and always on, and members can't turn it off or remove it. In Claude Code sessions that sync the member's account plugins, a required plugin stays on too. The condition matters: this holds for sessions that sync account plugins, which hers does. Administrators who set plugin policy for the Claude Code command line itself use Claude Code's managed settings.